**I found "Set up ZDR for your end customers" for Amazon Bedrock, but the Claude usage I care about is our own employees'. Same steps?**

No, those steps are for a different audience. Zero data retention (ZDR) for Claude on Amazon Bedrock splits by who it serves:

- For your end customers, follow "Set up ZDR for your end customers".
- For your company's own use, which is your case, ask your Anthropic account team how to start.

ZDR on Bedrock is also an exception to the usual way of creating a linked cloud account, the link that shows Anthropic you administer the AWS account. To get ZDR on Bedrock, the link starts from AWS rather than from entering the account ID in the Verification Portal.